**Transcript mode (`Ctrl+o`) in fullscreen rendering**

`Ctrl+o` opens transcript mode in Claude Code's fullscreen rendering, which is a research preview. Once in transcript mode, `/` searches the conversation and `[` writes the conversation to the terminal's scrollback. These keys take the place of `Cmd+f` and tmux search, because fullscreen rendering holds the conversation in the terminal's alternate screen buffer rather than in scrollback.